Engineers, data scientists, and researchers on Claude Enterprise can warrant individual spend limits that are higher than others or uncapped, provided admins balance this by ensuring each task gets the appropriate Claude model. Very low consumption deserves attention too, since it can mean a user hasn't been activated. To see how frequently members hit their caps, admins should make a monthly visit to the Usage page and review Time at limit.